**Asking for a final answer with no more tool calls**

Near the end of an agent run, a harness may want Claude to reply without calling tools. Deleting the `tools` array from the Claude API request looks like the simple route, but it changes the tool set that the preserved-thinking prefix check compares, which breaks earlier `thinking` blocks. Keep the tool definitions in the request and add the parameter that turns tool use off, `tool_choice` with type `none`:

```json
"tool_choice": {"type": "none"}
```